# Troubleshooting: `A hook of the "<plugin>" plugin gave no usable answer`

**Where it appears:** an SSH session in Claude Desktop, in which Claude Code runs on a remote machine. The message shows your plugin's name in place of `<plugin>`.

**What to fix:** a hook is a part of a plugin that runs a command, and that command can call other programs, such as `python3` or `jq`. Find out which programs this hook's command calls and install them on the remote machine.

**If you need help from whoever manages the remote machine:** give them Claude Desktop's logs. These include `ssh.log`, the record that Desktop keeps of its SSH connections.

1. In Claude Desktop, open **Help > Troubleshooting**.
2. Choose the item that matches your system:
   * **Show Logs in Finder** on macOS
   * **Show Logs in File Explorer** on Windows
   * **Show Logs in File Manager** on Linux
3. Go to your Downloads folder, where Desktop saves the logs as a zip file.
4. Read through the files before you pass them on. Names and other details from your environment can appear in them.
5. Send the zip file, and state which host failed and at what time. The logs may not name the host, so the recipient needs this from you.

**A different message:** `<plugin> runs without its hooks on <host>` is handled another way. When it comes with a step to take, do that step and then begin a new session.